A refusal from Claude does not have to be the end of a Claude API request, because a different model can take the refused request over. Doing so correctly depends on knowing which models are able to fill that role and what needs changing in the request when one of them does. Claude Platform calls a model in this role a fallback model, and it records both the eligible models and the request changes in its Fallback models reference.